**`/resume` and `/teleport` under Remote Control**

`/resume` and `/teleport` can end a Remote Control connection in Claude Code. Claude Code 2.1.325 (November 13, 2026) changed both commands to disconnect first if the connected session has a share link, and also if that cannot be checked. To reconnect afterwards, run:

```
/remote-control
```